# uv or pip: two routes into the Claude Cookbooks toolchain

Development on anthropics/claude-cookbooks requires Python 3.11 or higher whichever package manager a contributor picks. The repository's CONTRIBUTING.md recommends uv and lists pip as the alternative. Both routes work from a clone of `https://github.com/anthropics/claude-cookbooks.git`.

| | uv (recommended) | pip |
|---|---|---|
| Environment setup | `uv sync --all-extras` | `pip install -e ".[dev]"` |
| Pre-commit hooks (checks run before each commit) | `uv run pre-commit install` | `pre-commit install` |

The uv route has an extra first step of installing uv itself, with `brew install uv` under Homebrew or with this script:

```bash
curl -LsSf https://astral.sh/uv/install.sh | sh
```

Running `uv sync --all-extras` then creates a virtual environment and installs the dependencies.

The repository's notebook validation stack has three parts: ruff, a fast Python linter and formatter that supports Jupyter natively; nbconvert, which executes notebooks for testing; and Claude AI Review, which uses Claude to review code. CONTRIBUTING.md writes the quality checks to run before committing in their `uv run` form:

```bash
uv run ruff check skills/ --fix
uv run ruff format skills/
uv run python scripts/validate_notebooks.py
```

Executing a notebook with nbconvert is an optional further test, and it requires an API key:

```bash
uv run jupyter nbconvert --to notebook \
  --execute skills/classification/guide.ipynb \
  --ExecutePreprocessor.kernel_name=python3 \
  --output test_output.ipynb
```